**Comparison: off-the-shelf moderation and MagicSchool's Claude Haiku 4.5 judge**

MagicSchool, a K-12 AI platform, changed how it screens student messages for self-harm and mental distress. The contrast below follows statements by two members of its AI Trust, Safety, and Quality group, Senior Product Manager Keanon O'Keefe and Staff Data Scientist Chris Rohlfs. An LLM Judge is a language model given text to evaluate, in this case a student's message.

| | Off-the-shelf third-party systems | Claude Haiku 4.5 as LLM Judge |
|---|---|---|
| Fit | Could not specialize to MagicSchool's educational use cases (O'Keefe) | Focused specifically on indicators of student self-harm and mental distress (O'Keefe) |
| Language | Did not always handle context appropriately and struggled with the nuance and complex language of these messages (O'Keefe) | Adopted because of that weakness (O'Keefe) |
| Accuracy | Produced false positives and false negatives across various categories (O'Keefe) | Flagged concerning cases accurately without overflagging benign content (Rohlfs) |

Rohlfs described how the choice was tested. Every model goes through extensive red-teaming, meaning deliberate adversarial testing, before it enters the platform. For student-facing tools, where the stakes are highest, he said Claude has consistently been the strongest choice, most notably against MagicSchool's safety benchmarks. The Haiku 4.5 layer was validated against established external benchmarks and MagicSchool's own user data, and Rohlfs said it outperformed alternative moderation services at the speed and volume the company requires. He called it an additional check among multiple layers of defense.

MagicSchool's moderation tool used to give false alarms, Rohlfs said, and the partnership with Anthropic together with advances to the moderation system brought a 3x reduction in incorrect flagging across key categories. In his view, too many flags on normal content teach educators to stop treating the tool as a meaningful signal.